**Briefing for engineering leads: review capacity under parallel Claude Code sessions**

*The constraint.* Anthropic's AI-native SDLC playbook, dated August 21, 2026, treats human review as the limit on how many Claude Code sessions an engineer should run at once. It suggests beginning with two or three per engineer. The real ceiling is how many streams that person can review properly, and sessions should be added only as long as review keeps pace.

*Easing the constraint.* The playbook's fourth stage, Test, holds that every session should check its own work before a human sees it, and that the configuration steering the agent should be regression-tested like the code it writes. Claude should always have some means of verification, whether tests, a build or a screenshot diff. The reasoning is that when an agent produces the code and the signal that it works arrives late, a person has to check all of the output and becomes the bottleneck.

*Governance.* Because more sessions generate more output, the playbook says controls have to come from configuration in the repo. Hooks (deterministic checks that run on each action matching them) and permission settings stored there apply to every session. What a session does is logged and attributed to the engineer who ran it.

*Measurement.* Two leading indicators are proposed. The first is concurrent sessions per engineer while review quality holds, counted from the OpenTelemetry export. The second is the share of the day spent steering rather than waiting. The lagging indicator is changes merged per engineer per week, to be read alongside the rework rate taken from PR history.